**Comparing what asset-comps researches: subject asset, competitors and landscape**

During its Research phase, the asset-comps skill in Anthropic's anthropics/life-sciences repository directs Claude toward several kinds of information. Competitors are ranked by threat level: Levels 1–2 are marketed and late-stage, and Levels 3–4 are early-stage. The subject asset, the one that competitors are compared with, is researched at Level 1 depth to fill its row in the main table.

| Item | Subject asset | Level 1–2 competitor | Level 3–4 competitor |
|---|---|---|---|
| Efficacy | Specific numbers for each reported trial | Specific numbers (response rates, confidence intervals, p-values) for each pivotal trial | Not listed |
| Trial context | Population, line of therapy, comparator | Population, line of therapy, comparator | Not listed |
| Safety | Incidence rates | Incidence rates, not just "common AEs" | Not listed |
| Dosing and route | Dose, frequency, route of administration, as approved or as used in the latest trial | Dose, frequency, route of administration | Not listed |
| Stage | Stage in the indication and region and the next stated milestone, each with its source | Development stage and timeline | Development stage and timeline |
| Other | None listed | Detailed mechanism of action; limitations and unmet needs; commercial context from public filings if marketed; head-to-head data if available | Detailed mechanism of action; mechanism differentiation; a key differentiator if notable |

The treatment landscape differs from all three columns because it is researched once, not per competitor. It has four parts: what the current standard of care (SOC) achieves, including the share of patients who reach treatment goals; unmet needs; combinations that are approved or in development; and the reasons that withdrawn or failed programs stopped.